`chat_cowork_unified_metrics.chat` in the Claude API's List User Activity response (`GET /v1/organizations/analytics/users`) includes `connectors_used_count`, `distinct_artifacts_created_count` and `distinct_connectors_used_count`. Each is the same measure as the same-named `chat_metrics` field, applied to activity recorded while members had Chat and Cowork unified (Cowork's features inside claude.ai chat) turned on. `distinct_connectors_used_count` is approximate in date-range mode, with typical error under 2%, and null on aggregated rows where it cannot be computed. Access needs a Claude Enterprise plan and the `read:analytics` scope.